Greta is a student writing her first Zoom Team Chat integration. She has seen code mention an access token and a refresh token, and she wonders whether they belong in her settings file alongside the app credentials she copied from Zoom Marketplace. The Team Chat environment variable reference in the partner-built Zoom plugin, kept in Anthropic's knowledge-work-plugins repository, treats them differently. It lists `ZOOM_ACCESS_TOKEN` and `ZOOM_REFRESH_TOKEN` as runtime-only values.

They appear under their own heading, separate from the six standard `.env` keys: `ZOOM_CLIENT_ID`, `ZOOM_CLIENT_SECRET`, `ZOOM_REDIRECT_URI`, `ZOOM_BOT_JID`, `ZOOM_SECRET_TOKEN` and `ZOOM_VERIFICATION_TOKEN`. Greta builds her `.env` file from that standard list and handles the two tokens as runtime values.